**Q: We signed a zero data retention agreement with Anthropic, so I assume every Anthropic product we touch is automatically covered. Right?**

Check that assumption before you rely on it. Product coverage is a question that Anthropic addresses separately for customers who hold a zero data retention agreement. The Anthropic Privacy Center (privacy.claude.com) has an article titled "I have a zero data retention agreement with Anthropic. What products does it apply to?" You will find it in the Commercial Customers collection, which serves users of the API, the Console, and the Team and Enterprise plans. Compare the products that your organization uses against what that article says the agreement applies to.